A junior analyst in corporate development is short on time and thinks the quickest way to fill a peer comparison is to have Claude look up each company's revenue online.

That shortcut is ruled out by the comps-analysis skill in Anthropic's anthropics/financial-services repository, which guides Claude in building comparable company analyses. Its instruction reads "NEVER use web search as a primary data source". The skill explains that web search lacks the accuracy, audit trails and reliability required for institutional-grade analysis, and that web results can be outdated, inaccurate or unreliable for financial work. It says that MCP data connectors, by contrast, provide verified data with proper citations. The analyst's figures should therefore come from the S&P Kensho, FactSet or Daloopa MCP if available, and otherwise from Bloomberg Terminal, SEC EDGAR filings or other institutional sources.